A contractor who maintains reporting scripts for two client companies finds an API key in an old configuration file and can't remember which company it belongs to. Before running anything with it, she wants to know whose account she would be acting on.

The Claude API answers this with an Organization endpoint called Get Current Organization:

```
GET /v1/organizations/me
```

It retrieves information about the organization associated with the authenticated API key. The path contains no organization ID. It ends in `me`, and the organization returned is the one tied to the key that authenticated the request. She sends the request with the key from the file and reads back information about the organization it belongs to.